Version 1 of a prompt opened a Claude conversation, version 2 was sent later and succeeded, and Claude has reasoned on several turns since. An engineer who restores version 1 to undo the change invalidates the most recent thinking blocks, because they came after version 2. Under preserved thinking on the Claude API, the reference point for a running conversation is the `system` and `tools` of its last successful request, which here is version 2. Going back to anything older sacrifices the newest thinking.